Months ago, someone at a ski-resort analytics firm dialed Claude Fable 5.1 down to work less hard, and now its snowfall-chart reader misreads too many graphs. The setting to revisit is effort, the level chosen per request that trades cost for intelligence. On Chartography, a 100-question chart-reading benchmark that Anthropic ran on Claude Managed Agents, Fable 5.1 alone scored 62.5 at `low` and 67.5 at `medium`, from two runs per setting on August 24, 2026. At `high`, its default, three runs on October 7, 2026 scored 82, 79 and 79, a mean of 80.0. Moving back to `high` is the change to test. One caveat applies to the lower figures: six attempts in the August runs hit the 15-minute session cap and scored 0. Run-to-run spreads on this benchmark reached up to 10 points.